**Q: Estate brief close: is two "go deeper" options a hard minimum?**

Not in every case. The estate-and-tax-brief skill, part of Anthropic's Claude for Financial Advisors plugin, normally has Claude end its chat reply with two to four directions the advisor could explore further. Two is a floor for a run that reached something, and the skill says it is "never a quota met by naming a direction that leads nowhere." When a brief was written around connected systems that never answered, the set gets shorter instead of padded. If the brief has nothing at all to go deeper into, Claude is told to offer the manual fallback it already owes the advisor, such as asking for a summary of the last meeting or a document to upload, and stop there.